**Letting in, pausing or blocking messages from other sessions**

A Claude Code session can receive text from your other sessions, sent with `SendMessage` or through the desktop app, as well as text posted to its inbox socket. To have Claude get all of it, choose `accept`. To see a notice while keeping the text away from Claude, choose `hold`; Claude Code releases what it held should `accept` apply later. To discard everything undelivered, choose `refuse`. These three values belong to the `crossSessionInbound` setting.